Placing the error guard in a manual streaming tool loop

A handler wrapped solely around `get_final_message()` misses the parse failure that eager input streaming (`eager_input_streaming: True` on a Claude API tool) can cause in Python, because the exception fires earlier, while events are being iterated. Truncated input does not trigger it, and malformed JSON can slip through silently. Only wholly unparseable JSON does, and the exception is `ValueError`, caught around the entire stream.

```python
try:
    with client.messages.stream(
        model="claude-opus-5-6", max_tokens=64000, tools=tools, messages=messages
    ) as stream:
        for event in stream:  # raised here
            if event.type == "input_json":
                print(event.partial_json, end="", flush=True)
except ValueError:
    print("unparseable tool input")
```